"Copyright © 2006–2026, The MITRE Corporation." is the copyright designation that MITRE's terms require copies of the Common Weakness Enumeration (CWE) to reproduce. The same line of notice continues, "CWE is a trademark of The MITRE Corporation." Both statements appear at the end of NOTICE.md, the third-party notices file of Anthropic's Claude Security plugin for Claude Code, which carries CWE-derived data.